After deleting a pending organization invite through the Claude API, a program that wants the deleted invite's ID finds it twice in the response, under two different keys. The key to use is `invite_id`. Its twin always carries an identical value, so moving existing code over changes nothing about the data that is read. That twin, which the Delete Invite endpoint marks as deprecated, is the field called `id`.